An Azure Key Vault external key config in the Claude API uses Anthropic's multitenant app when the request names no application. The one case for naming an application is a single-tenant app registration in the customer's directory, whose Azure AD application (client) ID is then passed along. That optional value is `client_id` in the Azure `provider_config` of `POST /v1/organizations/external_keys`. The config below leaves it out and so relies on the multitenant app:

```json
"provider_config": {
  "type": "azure",
  "key_name": "<key name within the vault>",
  "tenant_id": "<Azure AD tenant ID>",
  "vault_uri": "https://{vault-name}.vault.azure.net"
}
```